On Claude Platform on AWS, **Request higher limits** takes the place of **Request tier increase** on the Claude Console's Rate limits page. It asks for higher rate limits or a higher spend cap. Access to the button depends on holding the Admin role in the Claude Console together with these two IAM actions:

```
ListAccountRateLimitIncreaseRequests
CreateAccountRateLimitIncreaseRequest
```

The role and both actions are all required.